**The one retryable project `404`**

Among the `404` errors that the Claude Admin API returns for a project in the project tags beta (header `ce-project-tags-2026-10-09`), exactly one deserves a second attempt: the `404` for a project that was created moments ago. It can last for a short time. The SDK doesn't retry it, so your own code must send the request again. Any other `404` for a project shouldn't be retried; check the ID instead.